**Does it matter whether the Claude Desktop gateway sign-in redirects to `localhost` or `127.0.0.1`? I thought I could pick either.**

It matters, and the choice depends on what your identity provider has registered. In Claude Desktop on 3P (third-party deployments), the `redirectHost` attribute of `inferenceGatewayOidc` accepts exactly two values, `127.0.0.1` and `localhost`. Choose `localhost` only if the redirect URI registered at your identity provider specifies it.

For example, if the registration reads `http://localhost:<port>/callback`, set:

```json
"redirectHost": "localhost"
```

If it reads `http://127.0.0.1:<port>/callback`, do not use `localhost`. For a provider that also requires an exact port match, set `redirectPort` too. The parent key is deprecated in favor of `inferenceIdpOidc`, with no end date.